**Briefing: what Anthropic's data team records about its Claude Tag agent**

*Context.* Anthropic's data team uses Claude Tag to answer employees' data questions in Slack. In an article dated August 13, 2026, the team said the sufficiency of an answer "is not something you can eyeball," and described the records it keeps instead.

*Per-question event.* Each question Claude Tag handles produces a structured log event containing:
- the skill files (markdown instruction files for Claude) that were loaded, and their versions;
- whether the user reacted with 👍 or 👎, or replied with a correction;
- any open data quality warnings on the tables touched.

Those warnings also appear in the footer of the answer, which puts a stale-data alert beside the number where the reader can see it.

*Per-query labels.* Separately, each warehouse query is tagged with the surface, the conversation, and, where Slack supplies it, the requesting user. The tags enforce nothing when the query runs. They support audit trails and cost attribution later.

*Two views.* The event telemetry feeds an adoption view and a correctness view. Adoption is the fraction of agent queries that route through the governed layer rather than ad hoc SQL, broken out by surface and domain. Correctness is the rate of 👎 reactions and corrections by domain, and it serves as the online proxy for accuracy between eval runs.

*Main finding.* The team called adoption "the single most actionable number we tracked." By its account, a dip in one domain almost always has one of two causes: a skill file has drifted, or people have begun asking a new class of questions that the semantic layer doesn't cover.